A travel-booking company used Claude Enterprise for a year before adding its own encryption key. A developer writes a runbook claiming that pulling the key makes every old chat and search entry unreadable.

The runbook is wrong about older content. A customer-managed encryption key (CMEK) takes effect up to a day after it is added, and data written before that point remains encrypted with Anthropic's key. Search indexes follow a similar rule: content indexed before the key took effect stays under Anthropic's key until it is updated or deleted. Revoking the company's key doesn't lock that indexed content.

The corrected runbook should split content by that moment. Chats and project files added or updated afterward are indexed under the company's key. Earlier index content needs an update or a deletion to leave Anthropic's key, and revocation alone doesn't change it.